Before her team adds a new tool for turning documents into narrated presentations, an operations lead wants to know what it actually contains and which website it talks to. She keeps a simple inventory of the team's tools and needs two lines to fill in.

The marketplace page for Explain by Scrimba, a plugin that lets a user ask their agent to explain anything as an instant narrated slideshow, answers this under "What's included". The plugin has two components:

- Scrimba Explain, which connects to scrimba.com.
- explain, which creates a Scrimba video explainer.

Her inventory therefore records one component for the connection to scrimba.com and a second component, named explain, for producing the video explainer itself.